**Translation exercise: the same loop in Ruby and in PHP**

*Task.* The Ruby loop below uses the beta SDK tool runner and tags tool results for prompt caching. Express it with the PHP tool runner.

```ruby
runner = client.beta.messages.tool_runner(
  model: Anthropic::Model::CLAUDE_OPUS_5_6,
  max_tokens: 1024,
  tools: [SearchDocuments.new],
  messages: [{role: "user", content: "Find notes on the Q3 launch"}]
)

loop do
  message = runner.next_message
  break unless message
  tail = runner.params[:messages].last
  if tail && tail[:role] == :user && tail[:content].is_a?(Array)
    tail[:content].each do |block|
      block[:cache_control] = {type: "ephemeral"} if block[:type] == :tool_result
    end
  end
  break if message.stop_reason != :tool_use
end
```

*Solution, piece by piece.*

**Construction.** PHP uses named arguments: `$client->beta->messages->toolRunner(maxTokens: 1024, messages: [...], model: Model::CLAUDE_OPUS_5_6, tools: [$searchDocuments])`.

**Stepping.** Ruby calls `next_message` inside `loop do`. PHP writes `foreach ($runner as $message)`.

**Finding the work.** Ruby inspects results that already exist. It confirms that the last entry is present, user-role and array-valued, then picks out the `:tool_result` blocks. PHP has no callback for changing the generated block, so it looks for tool *calls*, runs each one and builds the result:

```php
if ($block instanceof \Anthropic\Beta\Messages\BetaToolUseBlock) {
    $toolResults[] = [
        'type' => 'tool_result',
        'tool_use_id' => $block->id,
        'content' => $searchDocuments->run($block->input),
        'cache_control' => ['type' => 'ephemeral'],
    ];
}
```

That test runs for each `$block` in `$message->content`, with `$toolResults` reset to `[]` every turn.

**Ending.** Ruby leaves through two explicit `break` statements, one for a missing message and one for a stop reason other than `:tool_use`. PHP needs neither. It wraps `$runner->pushMessages()`, which receives the assistant message and then the results, in `if ($toolResults !== [])`. A turn without tool calls pushes nothing, and the untouched state allows the loop to exit.